**Sorting out what lands in a company-owned bucket**

A freight-booking company uses Claude to draft shipment quotes, and its platform engineer is about to point Anthropic's output at a bucket in the company's cloud account. She plans to treat everything inside as one pile, with one list of readers and one outage plan.

That plan is too coarse for customer-owned storage under Enterprise Frontier Safeguards (EFS, in beta). Three categories of data can arrive in the bucket. Sealed Safety Data is encrypted prompts, responses and model reasoning. Transcripts are readable copies of prompts and responses. Safety Correspondence covers Safety Cases, Safety Notices and the company's Safety Case Responses.

The categories differ on two points: who is able to read them, and what follows when Anthropic can't write to the bucket. She should therefore answer both questions once per category, in her access plan and in her outage plan.